`mid-conversation-output-config-2026-07-01` is the beta that enables per-message effort for Claude on Amazon Bedrock (`bedrock-runtime`). With it, a `role: "system"` message in an InvokeModel request can set `output_config.effort` and change effort mid-conversation. The beta alone is not enough, because the model must also be listed as supporting per-message effort on this endpoint. When either requirement is unmet, the request can fail with the 400 error `messages.N.output_config: Extra inputs are not permitted`, where `N` is the position (index) of the `system` message in `messages`.